**When the continuation of a Claude reply also falls short**

Resuming an interrupted text reply on Claude 4.6 and later models opens a second Messages API stream, and nothing guarantees that it completes. An app that joins the two parts without checking could present an unfinished answer as whole. To prevent that, Python code confirms after the second loop that Claude finished, and raises an error otherwise. The value to test is the resumed stream's `stop_reason`, where anything except `"end_turn"` counts as incomplete. These lines sit inside the resumed stream's `with` block, after its loop:

```python
end = stream.get_final_message().stop_reason
if end != "end_turn":
    raise RuntimeError(f"incomplete: {end}")
```